Mei administers a cluster for a film-effects shop and wants a passing glitch in her launch script to lead to another attempt, not a stuck session.

The script is a shell `spawn-runner` hook, run by the orchestrator to start runners on demand in Claude Code self-hosted environments (public beta on Team and Enterprise plans). Exit 1 is retryable, while 2 or higher blocks the session. These lines, placed directly below the `#!` line and above anything that can fail, turn failures into exit 1:

```bash
set -e
PERMANENT=; permanent() { printf '%s\n' "$*" >&2; PERMANENT=1; exit 2; }
trap 'rc=$?; [ "$rc" -eq 0 ] || [ -n "${PERMANENT:-}" ] || exit 1' EXIT
```

To test, she adds `no-such-command` directly below the `trap` line, runs the hook file from her shell, checks that `echo $?` prints `1`, and removes the line. She then reviews the rest of the hook, since these lines change how it behaves.